Most of Aiko's week at a nonprofit is ordinary web development: adding a form field, fixing a reported bug, writing tests, and reviewing a colleague's change. She is new to Claude Code and doesn't want to weigh model choices before each task. Sonnet is the one to settle on. It is the recommended default model in Claude Code and the right choice for most tasks, namely everyday feature work, bug fixes, tests, documentation, and code review.

To select it, she types `/model` in her session and picks Sonnet. The same command switches models mid-session when a task falls outside that range. Opus is the choice for large refactors, complex debugging, or high-stakes changes, and Haiku is the choice for quick questions, formatting, and mechanical edits where speed wins.